Asking for the Compliance API state that an organization already has does not fail and changes nothing. If the Compliance API is off and a request asks for `disabled`, the call succeeds with the settings untouched, and the same holds for requesting `enabled` when it is on. This is how the Claude API's Update Compliance Settings endpoint, `POST /v1/organizations/compliance_settings` (listed under beta), handles a `state` equal to the current value.